**Q: Can I remove a single Claude Code cloud session, or am I stuck waiting for the retention period to run out?**

There's no need to wait. You can delete individual Claude Code cloud sessions at any time. Deleting one permanently removes that session's event data, so be sure you no longer need it before you go ahead.

Sessions that you ran on your own computer with your claude.ai account are handled through a different control. To ask Anthropic to delete its copies of those, search **Settings** on claude.ai for **Delete sessions stored by Anthropic** and select **Delete**. That action can also remove your Remote Control sessions from claude.ai/code.